**Adapting another host's entry point for Claude**

A developer whose MCP tool already declares entry points for some other host has one specific thing to verify before expecting Claude to list the app on its Artifacts page: the tool's `_meta` must include `ui.resourceUri`, as in this fragment.

```json
"ui": { "resourceUri": "ui://example/home" }
```

Claude requires that field in addition to the entry point declaration. The declaration itself lives under the same key in Claude, `openai/ui`, which originates in the OpenAI MCP extensions.